Pasting three screens of spreadsheet formatting rules into every prompt is how a beekeeping supply shop currently gets inventory workbooks from Claude. The developer wants the know-how loaded on demand and needs to know what the request must contain.

Agent Skills fit: they package instructions and resources that Claude loads when relevant, and Anthropic provides a pre-built Excel (xlsx) Skill alongside support for custom ones. In a Messages API request, two things are required. First, each Skill appears as an entry in the `container.skills` list, identified by two values, its `type` and its `skill_id`. Second, the request includes the code execution tool, since Skills run in that tool's container. If the shop combines the Excel Skill with a custom Skill holding its formatting rules, `container.skills` gets two entries, each with its own `type` and `skill_id`.